# Troubleshooting: the Plugins API rejects a new plugin version

This entry covers `4xx` responses from `POST /v1/organizations/plugins/{plugin_id}/versions`, the endpoint of the Claude Enterprise Plugins API that stores an upload as a new version of an existing plugin. The call needs an Enterprise Admin API key with the `write:plugins` scope, and on success it returns the version.

**`400`.** Three causes are worth checking.

- The plugin lives in a marketplace synchronized from Git. The endpoint serves plugins in `manual` marketplaces, so edit the repository instead.
- The manifest's `name` differs from the plugin's `name`. Correct the manifest so that the two are equal.
- The upload breaks the upload requirements. These match the ones for creating a plugin, as do the `files[]` and `release_notes` body fields.

**`403`.** A member owns the plugin. Versions can be added through this endpoint only when the organization is the owner.

**`413`.** The request body is larger than 200 MB.

**`409` without an `error_code`.** Other work on the same plugin has not finished: either another upload or a change of the served version (the version that members receive). Send the request again shortly.

**`409 skill_name_taken`.** The plugin is in the library marketplace, and the new version adds a skill whose name an organization skill already has. Either rename the skill in the plugin or remove the organization skill in claude.ai.

The two conflicts share a status, so read `error_code` before deciding what to do. The first calls for a short wait, and the second calls for a rename or a removal.